**I'm new to this and want a summary view of my environment's work queue rather than a list of every item. Is there an endpoint for that?**

There is. The Claude API's beta Environments API includes Get Queue Statistics, which returns statistics about the work queue for a given environment:

```
GET /v1/environments/{environment_id}/work/stats
```

Replace `{environment_id}` with the ID of the environment whose queue you want to inspect. It is a `GET` request ending in `/work/stats`, and it differs from List Work Items, `GET /v1/environments/{environment_id}/work`, which lists the work items themselves instead of reporting statistics about the queue.